**Our connector list includes entries none of our admins remember adding. Also, where do I see what our custom roles permit on a connector?**

The list includes any connectors that Anthropic added, and each entry shows who added it. In the Connectors API, these reads cover both of your questions:

```http
GET /v1/organizations/connectors
GET /v1/organizations/connectors/{connector_id}
GET /v1/organizations/connectors/{connector_id}/rbac_roles
```

The first two return your organization's connectors, showing for each whether it's on, which tools it restricts and who added it. The `rbac_roles` path returns what each custom role allows on one connector. Send `anthropic-beta: ce-connectors-2026-09-16` on each call, or you get 404. The API is in beta for Claude Enterprise organizations and unavailable with HIPAA readiness enabled.